**Getting a TRES Finance report file from Claude Code**

To have Claude Code produce a TRES Finance report and hand back a presigned download `link`, several things must happen in order: choosing the report, starting the export, confirming a report row exists, and polling until the status reads `DONE`. Analysis of the downloaded file can follow if wanted. All of this runs as GraphQL against TRES Finance's BFF through the tres-mcp MCP server. The skill that carries it out is tres-report-create, part of the TRES Finance blockchain accounting plugin in anthropics/claude-plugins-community.